A planner in a regional health office must brief her director on how long people live, how long they live in good health, and how much illness traces back to particular risks. She wants to know whether one tool covers all of it. The IHME GBD connector for Claude, which queries the Global Burden of Disease database of the Institute for Health Metrics and Evaluation, covers deaths, DALYs, YLLs and YLDs. It also covers risk factor exposures and attributable burden, along with life expectancy, healthy life expectancy (HALE), child mortality, population and fertility. Detailed injury, impairment and pathogen data are available too. For comparisons across levels of development, it supplies Socio-demographic Index (SDI) context. Life expectancy, HALE and attributable burden answer the three parts of her brief.